A `managedMcpServers` entry for Google's Gmail server gives Claude access to email attachments in Claude Desktop deployed on third-party inference. The `managedMcpServers` setting holds the MCP servers that an administrator configures for the organization. Once Gmail is among those entries, Claude can open an email's attachments and save them. Each attachment can be up to 12 MB. The capability requires Claude Desktop 19.56994.0 or later.